`.claude/brand-voice.local.md` is the settings file for Brand Voice, Tribe AI's plugin for Claude Cowork. The settings it holds include the company name, the enabled platforms and the search depth. The plugin's `/brand-voice:discover-brand` command, which searches connected platforms for brand materials, tells Claude to check this file as the first of its numbered steps.